A chess-coaching site offers two kinds of feedback: a one-line remark after each move and a thorough post-game review. Its developer, working with Claude Fable 5.2 (`claude-fable-5-2`), wants light reasoning for the remarks and deep reasoning for the reviews, and is looking for the right dial.

The dial is the effort parameter. On Claude Fable 5.2, adaptive thinking (the mode in which the model decides how much to think) is always on and can't be switched off, and effort is the control that steers how deeply it thinks. On the Claude API, the default effort for Claude Fable 5.2 is `high`. The developer can leave the post-game review at that default and set a lower effort level on the move-by-move remarks, so that both features use the same model with different depths of thinking.